`/design-sync`, the Claude Code command that publishes a React design system to claude.ai as a Design System artifact, has a session requirement. It needs a local session in which artifacts are available for your plan and sign-in. Two kinds of session are excluded: cloud sessions and `claude remote-control` sessions can't sync to an artifact.